HTTP status `200` is the status that an MCP server supporting Claude file transfers should use for every result it sends. File transfers let a connector's tool receive files from Claude or return files to it, through the experimental `io.modelcontextprotocol/files` extension. If a result arrives under a different status, Claude might interpret it as an error, or might not read it at all.